**Q: Reading anthropic-sdk-ruby, I get the impression that library code uses Ruby pattern matching while the example scripts stick to `case … when`. Is that intentional, or am I seeing a coincidence?**

Your impression is correct, and the split is intentional. The CLAUDE.md contributor guide for the Anthropic Ruby SDK calls pattern matching the house idiom in `lib/` and `test/`, two directories that the Sorbet type checker doesn't read. The examples are different because they are typed: CI checks them with `srb typecheck --dir examples`, and they use `case … when`. Follow pattern matching in library code and tests, and `case … when` in typed examples.